**Responding to changes in a Zoom app's own state**

A Zoom app can be told about three kinds of change to itself. If a meeting starts while it sits in the main client, its running context changes, and the Zoom Apps SDK passes `runningContext` through `onRunningContextChange`. Moving into a separate window or returning from one yields `isPopout` through `onAppPopout`. A change in whether the app is being shared yields `isShared` through `onShareApp`.

```javascript
zoomSdk.addEventListener('onRunningContextChange', (event) => {
  const { runningContext } = event;
});

zoomSdk.addEventListener('onAppPopout', (event) => {
  const { isPopout } = event;
});

zoomSdk.addEventListener('onShareApp', (event) => {
  const { isShared } = event;
});
```